One extra block behind your tool results is enough to stop a deferred web fetch from resolving. In the Claude API, when Claude directly calls the `web_fetch` server tool together with a tool your code runs, the assistant turn stays open only while your reply is purely `tool_result` blocks. Trailing content such as text signals that the turn is over. The request then fails with a 400 `invalid_request_error` like "`web_fetch` tool use with id `srvtoolu_01HxbWnMRmbWyMfUtJKC45rA` was found without a corresponding `web_fetch_tool_result` block".